**For a confirmed violation, do I just paste every policy category from the EFS Case file into my response?**

Copy only those you confirmed, and no more than four. When you answer an Enterprise Frontier Safeguards (EFS) Safety Case on Amazon Bedrock, which is the file listing transcripts that automated review flagged, a violation is reported by setting `determination` to `violation` and filling `policy_categories` from the Case's own list. If your investigation found misuse but none of the Case's categories fits, use `other`:

```json
{
  "schema_version": 1,
  "case_id": "<id from the Case file>",
  "submitted_at": "2026-12-17T19:12:40Z",
  "determination": "violation",
  "policy_categories": ["other"],
  "verdicts": []
}
```

The response goes in the bucket as `review-responses/CASE_ID.json` within 7 calendar days of the Case's arrival.